**Is `high` the ceiling for effort in the Claude API? I figured it was low/medium/high like everything else.**

There are two levels above it. `output_config.effort` takes five values, in ascending order: `low`, `medium`, `high`, `xhigh` and `max`. What you get when you leave it unset depends on the model. Claude Opus 5 defaults to `high`, whereas Claude Opus 5.6, Claude Sonnet 5.6 and Claude Opus 5.5 default to `medium`. To run at a specific level, set it in the request, as in this Python call:

```python
response = client.messages.create(
    model="claude-opus-5-6",
    max_tokens=16000,
    output_config={"effort": "xhigh"},
    messages=[{"role": "user", "content": "What is 27 * 453?"}],
)
```

On Claude Opus 5, pairing `xhigh` or `max` with `thinking={"type": "disabled"}` returns a 400.